**Q: I assume the caption skill in the Instagram Reels Skills - Automations.app plugin gives you a long list of calls to action to stack under the video. Is that right?**

No, the listing describes one next action, not a list. The skill is `reels-caption-cta`, part of this Claude marketplace plugin, and "CTA" in its name refers to that call to action. It drafts three things: authentic Reel captions, relevant discovery context, and a single feasible next action. The listing puts two conditions on that action. It should be feasible, and it should be consistent with the actual video. If you want several competing prompts under one Reel, that is different from what this skill is described as drafting.